Project-filtered user activity in the Claude Enterprise Analytics API works with classic project IDs only. An ID beginning with `chan_`, the prefix of the new projects experience, returns a 400 error. Each day's project activity for a user is counted in a single place. It goes to `chat_cowork_unified_metrics.chat` if the user sent a chat message that day in Chat and Cowork unified (Cowork's features in claude.ai chat), and to `chat_metrics` otherwise. Under this filter, `distinct_skills_used_count` in `chat_metrics` is `null`, meaning not available.